Repairs at a property management firm are logged as ClickUp tasks. The maintenance supervisor wants to catch up on what technicians wrote about a leaking roof, leave a reply, add the contractor's quote and label the job. He asks whether Claude's link to ClickUp covers those smaller actions around a task.

It does, through four tools in the ClickUp connector listed in the Claude marketplace. Comments are handled by a pair: `clickup_get_task_comments` retrieves a task's comments, and `clickup_create_task_comment` adds a new one. Files are attached to a task with `clickup_attach_task_file`, which suits the contractor's quote. Labels are covered by `clickup_add_tag_to_task`, which puts a tag on a task. Reading the discussion, replying, attaching and tagging each have their own named tool in the ClickUp connector.